**The response body will not say why a token was refused**

Rereading the error from a rejected Claude API token exchange reveals no cause. Under Workload Identity Federation, where a workload swaps its identity token for an access token, the `401` response of type `authentication_error` with the message `Authentication failed` is opaque. To learn the actual deny reason, open the Claude Console and consult the authentication history page, located at `https://platform.claude.com/keys/workload-identity?tab=history`.